**`external_keys.validate` and `external_keys.delete` (Anthropic Python SDK, beta)**

`client.beta.organization.external_keys.validate(external_key_id)` validates an external key by sending POST /v1/organizations/external_keys/{external_key_id}/validate, and it returns an `ExternalKeyValidateResponse`. Its sibling `client.beta.organization.external_keys.delete(external_key_id)` deletes the key with DELETE /v1/organizations/external_keys/{external_key_id} and returns an `ExternalKeyDeleteResponse`. Each beta method takes only the key's ID, and neither returns a `BetaExternalKey`.

```python
# client is an Anthropic Python SDK client
result = client.beta.organization.external_keys.validate(external_key_id)
# -> ExternalKeyValidateResponse
deleted = client.beta.organization.external_keys.delete(external_key_id)
# -> ExternalKeyDeleteResponse
```